**PHPStan can't find `ContentShape`. What is it called now?**

*Our annotations for Claude message content reference it, and we just upgraded the PHP SDK.*

Use `MessageContentParamShape`. The Claude PHP SDK for API version `2026-10-21` renamed the classes that hold a message's content, and their PHPStan types follow the new class names. Update these references:

| Old name | New name |
| --- | --- |
| `MessageParam\Content` | `MessageContentParam` |
| `BetaMessageParam\Content` | `BetaMessageContentParam` |
| `ContentShape` (PHPStan type) | `MessageContentParamShape` |

The non-beta classes are in `Anthropic\Messages`, and the ones with the `Beta` prefix are in `Anthropic\Beta\Messages`.